`RefusalFallbackMiddleware` accepts, as its constructor argument, a list of arrays that each contain a `'model'` key. This is the same shape that the beta server-side `fallbacks` argument uses in the Anthropic PHP SDK:

```php
// client-side
new RefusalFallbackMiddleware([['model' => 'claude-opus-4-8']]);

// server-side, on $client->beta->messages->create()
fallbacks: [['model' => 'claude-opus-4-8']]
```

The middleware, found in `Anthropic\Lib\Middleware`, retries refused `->beta->messages` calls for providers without server-side support, and its model value has to be that provider's model ID. It isn't used with `MantleClient` or `Foundry\Client`.